The front desk manager at a hair salon, Amina, spends each afternoon reminding clients about the next day's bookings. She wants those reminders sent simply and reliably, and she has no interest in learning separate rules for each messaging channel.

Her task matches what Infobip Message is meant for. The plugin's Claude Marketplace listing says it is built for "straightforward notification and alerting use cases" and names four examples: order confirmations, delivery updates, appointment reminders, and one-off customer notices. The listing describes its intended user as someone who wants "simple, reliable delivery without managing channel-specific logic", that is, without separate handling for SMS, RCS, MMS, and Viber, the channels the plugin sends on.

Amina's daily messages are appointment reminders. A message announcing that the salon will close early one day would be a one-off customer notice.